**Q: Where do disqualified options go in a Claude for Manufacturing trade study? A separate list, I assume?**

That's right. The trade-study-report skill tells Claude to keep two lists separate throughout the study. The ranked comparison holds only options that meet every hard requirement. The constraint compliance summary holds every disqualified option, each with the specific requirement it violated named plainly. A disqualified option is not folded into the bottom of the ranking as a low score. The skill illustrates the wording this way: "Option D is excluded from the ranking: it exceeds the 400mm envelope constraint at 412mm. This is disqualifying, not a scoring penalty — see the constraint compliance summary."